**Q: Prereqs for running tfcompat locally?**

Two things: Go, and Terraform at version 1.15 or later. tfcompat is the breaking-change check in `tools/tfcompat/` of the anthropics/terraform-provider-anthropic repository. You start it with a `go run` command from the repository root. It builds the Anthropic Terraform provider from the base and the head of a change, then runs Terraform's validate and plan on the same configurations under both builds. If your installed Terraform is older than 1.15, upgrade it before running the tool. You will also need a checkout of the base branch to compare against, which you can create with `git worktree add ../base origin/main`, or with the branch your change targets.